**Do I filter a server's tools inside `mcp_servers`? That seems the logical spot.**

The filtering lives elsewhere. In Claude Managed Agents (beta), `mcp_servers` only defines connections to Model Context Protocol (MCP) servers. Tool availability is set on the matching `mcp_toolset` entry in `tools`, through two fields. The `default_config` object sets the default for the server's tools, and the `configs` array carries per-tool entries.

```json
{
  "type": "mcp_toolset",
  "mcp_server_name": "github",
  "default_config": { "enabled": false },
  "configs": [{ "name": "get_issue", "enabled": true }]
}
```

A `configs` entry accepts `name`, `enabled` and `permission_policy`, nothing more. For `name`, use the bare tool name exactly as the server reports it.